**`rollout restart deployment/mcp-tunnel` after a new CA's certificate is deployed**

```bash
kubectl -n mcp-tunnel rollout restart deployment/mcp-tunnel
```

This command restarts a Claude Enterprise MCP tunnel's deployment on a Helm install that uses the name `mcp-tunnel`. When you replace the certificate authority (CA) of a server certificate you supplied, run it in each cluster after deploying the certificate from the new CA, so that the old certificate stops being served. Then wait until the rollout ends and no old pod remains. The tool-call test comes after that.